# Briefing for a product lead: what adopting a Claude button involves

**The offer.** Claude Platform OAuth supports two buttons in an application's interface. The sign-in button is for signing in with Claude. The Linked billing button is for Linked billing, and it leads to an approval that the application's back end starts. Little design work is left to the team, since Anthropic specifies each button's words, HTML, CSS, colors, sizes and logo.

**The maturity risk.** The feature is prerelease software that Anthropic classes as a Beta Service. Two warnings come with that status. First, it might not be suitable for production use. Second, the endpoints, the parameters and the behavior can all change during the beta, so an integration may need rework.

**The governing agreements.** The beta is provided under the Service Specific Terms and under the company's agreement with Anthropic, of which the Commercial Terms of Service are one example. Use of the Claude name and logo is covered separately for each button:

- Sign-in follows the Linked Identity Terms: https://www.anthropic.com/legal/linked-identity-terms
- Linked billing follows the Linked Billing Beta Terms: https://www.anthropic.com/legal/linked-billing-terms

**Interface consequences.** A sign-in button belongs next to the application's other sign-in options, so the login layout needs room for one more choice. The team can select that button's label from six listed phrases. The Linked billing button has one given phrase, "Link your Claude organization", so no wording decision is needed there.

**Questions to settle before scheduling.** Does the product need sign-in, Linked billing or both? Who reads the terms for each button? Can the roadmap absorb changes to a beta integration?